The report-only-systems rules in Anthropic's Claude for Financial Advisors plugin warn about default date ranges in portfolio reports. According to these rules, which cover portfolio systems that run reports but return no structured holdings, a report's parameters can come back with a date range already filled in, and that default is not the period being worked on. If it is passed through, the report runs for some other window. The call still succeeds, so nothing shows that the period is wrong.